Ingesting live audio, video or a transcript as a stream is a routing signal of its own in the Zoom plugin published in Anthropic's knowledge-work-plugins repository. The routing table of the plugin's Query Routing Playbook words the signal as "Live audio/video/transcript stream ingestion" and justifies the route with "Real-time media and transcript pipeline". When a developer's request matches that description, Claude hands it from the `zoom-general` routing layer to the skill named `zoom-rtms`.